**Q: Can two of us edit a Claude artifact at once, or do we take turns? And does Claude only take requests from whoever created it?**

You can work simultaneously. In a shared Claude doc, deck, design, sheet or whiteboard, people with edit access can work at the same time and see each other's changes as they happen.

Claude isn't limited to the creator either. It keeps working on the shared artifact whenever you or a teammate with edit access asks for a change. Edit access is the condition for both, and you choose what each person can do when you share. Claude Sheets and Claude Whiteboards are in beta and require a paid plan (Pro, Max, Ultra, Team, Enterprise).